**A string goes in, an object comes back: the model of a Bedrock agent**

Code that creates a Claude Managed Agents agent on Amazon Bedrock (beta) may send the inference profile ID as a bare string, but it should expect an object in the reply. A sample request to `POST /anthropic/v1/agents` contains:

```json
"model": "us.anthropic.claude-sonnet-5-5"
```

In the sample reply that ID sits under `id`, next to `effort` (such as `{"type": "low"}`), `inference_geo` and `speed` (such as `"standard"`). All four keys belong to the `model` field of the returned agent.